A path ending in `.local/share/claude/bin/claude` on macOS or Linux, or `.local\share\claude\bin\claude.exe` on Windows, is part of the Claude Code native install. It can appear when you list the `claude` binaries in PATH with `which -a claude` (macOS/Linux) or `where.exe claude` (Windows PowerShell) while checking for conflicting installations. Count it with the native install, not as a separate copy from another installer.